**Q: Where do I change Claude Tag's default model and custom instructions, and do I need to be an Owner?**

Use the Claude Tag admin page, under Organization settings › Products. It controls access, custom instructions, the default model and where Claude Tag (Claude working in Slack) may operate. These are set per scope, a scope being the organization-wide Slack page, a paired workspace or a single channel. The admin page also holds each channel's `How Claude participates` choice, which makes Claude Tag ambient or mention-only there.

An Owner changes this page. On an Enterprise plan, a Claude Tag admin, a member whose custom role has the `Claude Tag Admin` permission, can manage most of it.